**The identity grep in `/scaffold-commerce-agent`**

`/scaffold-commerce-agent`, from the commerce-builder plugin in anthropics/commerce-agents, greps the generated shell (the service, console, or other host code around the agent) during its verify step. The grep confirms that after session start, requests carry the session id alone, and that no request field or tool argument names a user, merchant, or operator. This is rule 10 of the commerce-trust-safety skill. When a shopping agent and a merchant agent are both scaffolded, the verification checks are repeated for each agent.